The "Delete Selected" button deletes multiple conversations at once in Claude's consumer products, such as Claude Free, Pro and Max. To use it, go to Recents by hovering over the left side of the window and selecting "View all". Hover over each conversation to be deleted and check the selection box that appears. Once the conversations are checked, click "Delete Selected".